**My plan was to have the MCP server unlock extra prompts on a connection once that client has made a certain call. Any problem with that on the 2026-07-28 spec?**

Yes, that design is prohibited. In Model Context Protocol (MCP) specification version 2026-07-28, a server that declares the `prompts` capability MUST respond to `prompts/list` with the set of prompts currently available to the requesting client. That set MUST NOT vary per-connection or as a side effect of other requests on the connection, and unlocking prompts after an earlier call is exactly such a side effect.

You still have flexibility. The set MAY be empty, and it MAY change over time. It MAY also vary by the authorization presented on the request, because credentials are per-request input rather than connection state.